**Troubleshooting: a Claude Managed Agents session stops making progress**

*Symptom.* A session in Claude Managed Agents (beta, `managed-agents-2026-04-01`) reports `requires_action`, and the task is incomplete.

*Cause.* The status `requires_action` does not mean the agent is done. The session is waiting on your client, either for a confirmation of a paused tool call or for the output of a custom tool (a tool that the client executes).

*Diagnosis.* List the session's events by polling:

```bash
HEADERS=(
  -H "Content-Type: application/json"
  -H "x-api-key: $ANTHROPIC_API_KEY"
  -H "anthropic-version: 2026-10-21"
  -H "anthropic-beta: managed-agents-2026-04-01"
)

curl https://api.anthropic.com/v1/sessions/$SESSION_ID/events \
  "${HEADERS[@]}"
```

To see the next page of events, add the `page` query parameter, as in `/v1/sessions/$SESSION_ID/events?page=page_abc123`.

Look for an `agent.tool_use`, `agent.mcp_tool_use` or `agent.custom_tool_use` event that carries `"evaluated_permission": "ask"`. Such a call is paused and stays paused until you answer it. Two situations produce that value: the permission policy is `always_ask`, or the policy is `auto` and no determination was reached. Choosing `auto` therefore does not rule out pauses.

*Fix.* Copy the paused event's `id` into `tool_use_id` and send a confirmation whose `result` is `allow` or `deny`:

```bash
curl -X POST https://api.anthropic.com/v1/sessions/$SESSION_ID/events \
  "${HEADERS[@]}" \
  -d '{
    "events": [
      { "type": "user.tool_confirmation", "tool_use_id": "sevt_abc123", "result": "deny" }
    ]
  }'
```

*Still waiting after `allow`?* Check whether the paused event was an `agent.custom_tool_use`. Allowing a custom tool's call does not execute it. Your client must run the tool and then send its output in a `user.custom_tool_result` event.